**Q: What safety features does Anthropic suggest for an API product that kids use? Is there a checklist?**

Anthropic's guidelines for organizations serving minors give four examples of safety measures for products that incorporate its API(s):

- Age verification systems
- Content moderation and filtering
- Monitoring and reporting mechanisms
- Educational resources and guidance for minors

Treat these as examples and not as a complete checklist, because Anthropic says the measures may include these four but are not limited to them. The expectation is that each organization adds safety features tailored to its own use case, so your product may call for measures beyond this list.